**Where `/output-style` works beyond the interactive terminal**

Claude Code's `/output-style` command lists and switches output styles, the instruction sets that control Claude's role, tone, and response format. It also works in non-interactive mode and in Agent SDK sessions, and from the mobile app or the web via Remote Control, where you can list and select only the built-in styles. Claude Code v2.1.269 or later is required. The built-in styles are Proactive, Concise, Explanatory, and Learning, alongside Default.